**Naming the workspace or channel behind a value**

An audit report can state which workspace or which channel set a value for Claude in Slack, not merely the level. With the beta Claude Tag API (Claude Enterprise organizations only), look at the setting's entry in `sources`. A workspace origin gives its ID in `slack_workspace_id`; a channel origin, such as `{ "type": "slack_channel", "slack_channel_id": "slch_011CZkZmRt4vNq8sHbYw2KdX" }`, gives it in `slack_channel_id`. Expect an array for `instructions`, because Claude Tag joins instruction text across all levels.